Mei built a set of lab-report instructions for Claude on her laptop and packaged it for her own use in Cowork. To avoid duplicates, her folder uses shortcuts (symbolic links) that point to templates stored elsewhere on the disk. She has no marketplace to publish to.

Cowork can install a plugin, a package that extends what Claude can do, straight from a file. Mei opens **Customize** in the sidebar, selects **Plugins**, chooses the upload option on the Plugins page, and selects the plugin package. Before uploading, she needs to fix the shortcuts: symbolic links in an uploaded plugin or skill are refused or left out. She packs the actual template files that the links point to into the package instead, then uploads it.